A web developer wants her agent to call a test server running on her own workstation, but the agent's container can't connect to it. Her machine runs rootless Docker, and she is using the self-hosted sandbox demos in anthropics/claude-quickstarts, where the Docker demos start one short-lived container per claimed session.

The runbook's fix for a container that can't reach a service on the host under rootless Docker is to set `SANDBOX_DOCKER_RUN_ARGS` when launching the sandbox side:

```
SANDBOX_DOCKER_RUN_ARGS="--add-host=host.docker.internal:host-gateway" ./start.sh
```

`start.sh` is the script that builds the image and leaves the host polling for work. With the variable set, the second half of the fix is the address: from inside the container, she refers to her workstation as `host.docker.internal`.